# Choosing extra LLM gateway settings for Claude Code

An LLM gateway is a proxy that an organization runs between Claude Code and the model provider. A base URL and a credential are the core of the setup. Every other setting below should stay unset until your administrator's instructions, your network's egress rules, or a troubleshooting step calls for it.

**The gateway routes or tags requests by a header.** Some gateways expect a tenant identifier or routing key on top of the credential. Put it in `ANTHROPIC_CUSTOM_HEADERS`, one `Name: Value` pair per line:

```bash
export ANTHROPIC_CUSTOM_HEADERS="X-Org-Route: prod"
```

The PowerShell equivalent is `$env:ANTHROPIC_CUSTOM_HEADERS = "X-Org-Route: prod"`.

**An extra header carries a short-lived token.** Set the `customHeadersHelper` settings key to a command that prints the header as JSON. This key is for extra headers; a credential that travels in `Authorization` or `x-api-key` belongs to `apiKeyHelper`.

**The credential changes or must be fetched.** An `apiKeyHelper` is a command that Claude Code runs to obtain the gateway credential in place of reading a static environment variable. Choose it if the credential expires on a schedule, if a vault or SSO command produces it, or if your administrator told you to configure one. A fixed string that you set once needs only the credential variable, such as `ANTHROPIC_AUTH_TOKEN` or `ANTHROPIC_API_KEY`.

**The network allows egress only to the gateway.** Model requests go through the gateway, but Claude Code also makes background requests outside that path, including version checks, telemetry and release notes, to Anthropic and to third parties such as GitHub. A restricted network makes them fail, and egress monitoring can show them as blocked connections. `CLAUDE_CODE_DISABLE_NONESSENTIAL_TRAFFIC=1` turns that traffic off, at the cost of auto-updates and the fast mode availability check.